Blank labels are showing up on a florist's order screen. The Go developer expected a nil somewhere whenever the Claude API sent `null`, found none, and let empty strings through.

A look at how the Anthropic Go SDK declares response structs explains it. This illustrative struct shows the pattern:

```go
type Animal struct {
	Name   string `json:"name" api:"nullable"`
	Owners int    `json:"owners"`
	Age    int    `json:"age"`
	JSON   struct {
		Name        respjson.Field
		Owners      respjson.Field
		Age         respjson.Field
		ExtraFields map[string]respjson.Field
	} `json:"-"`
}
```

The tag `api:"nullable"` marks a property that may arrive as `null`, but `Name` remains a plain `string` and reads as `""` in that case. The metadata sits in the `JSON` struct, tagged `json:"-"`, with one `respjson.Field` per property. For a value `res` of this type, checking `res.JSON.Name.Valid()` tells the screen when to show a placeholder.